**Got a minimal example script for Claude Code's `fileSuggestion` setting?**

This Bash script reads the JSON that Claude Code sends on stdin, extracts the `query` field with `jq`, and passes it to a repository file index:

```bash
#!/bin/bash
query=$(cat | jq -r '.query')
# Replace your-repo-file-index with your own file search command
your-repo-file-index --query "$query" | head -20
```

`your-repo-file-index` is a placeholder, so substitute the search command your repository uses. The paths it prints, one per line, become the `@` autocomplete suggestions, of which Claude Code shows at most 15. Register the script in settings:

```json
{
  "fileSuggestion": {
    "type": "command",
    "command": "~/.claude/file-suggestion.sh"
  }
}
```

Under the status line and file suggestion gates, Claude Code turns the command off or runs only a managed value.